Explicit breakpoints and top-level automatic caching are meant to be combined in multi-turn agents on the Claude API. A breakpoint marks a position in the prompt for caching. The recommended placement is one explicit breakpoint on the static system prefix, with top-level automatic caching covering the conversation tail. The combination applies where automatic caching is available.